**The Whenever plugin for Claude bundles several connectors, right? Which endpoints do they use?**

No, it includes just one. On the Claude marketplace page for the Whenever plugin, the list under "What's included" has a single item: a connector that shares the plugin's name, Whenever. A connector here is the component that links Claude to an outside service, and this one connects to `mcp.whenever.dev`. That address is the only endpoint the listing shows. The plugin as a whole is described as a way to build and manage Whenever workflow automations from Claude, and the Whenever connector is the one component listed for it.